# How to Fetch a Model's Details from the Claude API with curl

This procedure uses the Claude API's beta Get a Model endpoint, `GET /v1/models/{model_id}`, which retrieves one specific model.

**1. Choose what to look up.** Put the value in a shell variable named `MODEL_ID`. It fills the `model_id` path parameter, a string that can be a model identifier such as `claude-opus-5-5` or a model alias.

**2. Send the request.** With your API key in `ANTHROPIC_API_KEY`, run:

```bash
curl https://api.anthropic.com/v1/models/$MODEL_ID \
    -H 'anthropic-version: 2026-10-21' \
    -H "Authorization: Bearer $ANTHROPIC_API_KEY"
```

The key travels as a bearer token in the `Authorization` header.

**3. Add other headers if you need them.** The endpoint defines three request headers, and every one of them is optional. `anthropic-version` is a string, set to `2026-10-21` in the command above. `anthropic-beta` is an array of AnthropicBeta values. `anthropic-workspace-id` is a string.

**4. Read the `capabilities` object.** In the endpoint's example response, each feature appears as a key whose value contains a boolean named `supported`. The twelve keys in that example are:

- `async_tools`, `batch` and `citations`
- `code_execution`, `compaction` and `context_management`
- `effort`, `image_input` and `pdf_input`
- `server_tools`, `structured_outputs` and `thinking`

To check PDF input, for instance, read `capabilities.pdf_input.supported` in the JSON that comes back.